With graduation a semester away, Amara, a journalism student, has a scattered list: work out which jobs suit her, write applications that still sound like her, and stop freezing in interviews. She wonders whether one resource covers all of it.

Claude Academy's "AI in career planning" lesson, in the AI Fluency for Students course, matches her list closely. By its end, students should be able to use AI thoughtfully for career exploration, skill building, job searching and job application support. They should also be able to create authentic application materials with AI support while keeping their unique voice, practice interview skills with AI as their coach, and build a strategic approach to career development that uses AI appropriately.

Amara can watch the lesson's video and then begin its career exploration exercise in a conversation with Claude or an AI of her choice.